The host `api.devexpress.com` is the address that one part of the DevExpress Blazor Components plugin connects to. That plugin, found in the Claude marketplace, bundles skills for DevExpress Blazor components such as the Grid, charts and the Pivot Table. The included item that makes the connection to `api.devexpress.com` is called Dxdocs.